An indie game artist has piled years of sprites, mockups, and discarded drafts into a single project, and it refuses to transfer to its new home. A project in standalone Claude Design (claude.ai/design) is too large to move to Claude when it holds more than about 4000 files or 1 GB. The fix has three steps in order: download a copy so nothing removed is lost, delete the files he doesn't need, and start the move again.

A different block is possible on the Claude side. A moved project becomes an artifact in Claude, and he may have reached a limit on artifacts. Deleting artifacts he no longer needs may make room, but everything in them is lost. After clearing space, he starts the move again. The standalone site closes on December 14, 2026.